**Choosing which tmux panes can send Claude Code notifications**

Getting a Claude Code hook's terminal notification (an OSC sequence) out of tmux means deciding which panes may send such sequences. Limiting it to visible panes takes the value `on`. Extending it to hidden panes of a session you're attached to takes `all`, which needs tmux 3.4 or newer. The permission isn't specific to Claude Code: any program running in an allowed pane gains it too. Both values belong to the `allow-passthrough` option, which must be enabled on tmux 3.3 and later.